Two models left the Claude API on June 15, 2026, following a deprecation notice dated April 14, 2026. Both IDs end in `20250514`. Code should use `claude-opus-4-8` where it named `claude-opus-4-20250514`, which is Claude Opus 4. It should use `claude-sonnet-5-5` where it named `claude-sonnet-4-20250514`, which is Claude Sonnet 4. These pairings are Anthropic's recommended replacements.